**Reviewing how tightly the containers are locked down**

Oksana, a platform engineer, reviews every container before it reaches her team's servers. A colleague wants Claude to call internal tools, and she needs to know what privileges the new containers get.

MCP Tunnels (private beta) connects Claude to MCP servers in a private network through two components: cloudflared, Cloudflare's tunnel agent, and Anthropic's MCP Gateway. The reference Docker Compose deployment runs them as non-root (UID 65532), with a read-only filesystem, no privilege escalation, all Linux capabilities dropped, and images pinned by SHA256 digest:

```yaml
user: "65532:65532"
read_only: true
security_opt:
  - no-new-privileges:true
cap_drop:
  - ALL
stop_grace_period: 30s
```

On the `mcp-gateway` service, `stop_grace_period: 30s` should match `shutdown_timeout` in the gateway config, which is the wait time for in-flight requests during graceful shutdown. This is a reference deployment, so her organization is responsible for adapting it to its own security requirements.